To get more prompt cache hits from a batch of Claude requests, make the requests overlap as much as they can. If one request analyzes a novel's themes and another summarizes it, both can carry the same system messages and the same full text. Beyond maximizing shared cached content, every request sent in the batch through the Message Batches API should include an identical `cache_control` block, such as this one:

```json
{"cache_control": {"type": "ephemeral"}}
```